Closing the app doesn't have to stop a task, and a missing connector doesn't have to rule out a website. Both behaviors come from cloud resources: a dedicated computer that can keep working once the app is shut, and a browser that handles sites for which no connector exists. They belong to Claude Duet, Anthropic's research preview of Claude for invited Pro, Max, and Ultra users. One limit applies while the preview runs: the browser can't be observed or controlled by you.